**Can users download their files again from self-hosted Claude Managed Agents?** *We let people upload a CSV, and I'd like a "download original" button backed by the Files API.*

The server can't back that button. On a self-hosted server the Files API is off until you set it up, and until then uploads aren't possible at all. Setup enables uploading, but clients still can't download what was uploaded.

Two further limits affect whether the agent's sandbox receives the CSV. Workers that you start yourself don't get files. On Kubernetes, sandboxes get files only after you also turn on copying, which is a step beyond setting up the Files API.